When a serverless application on AWS needs its infrastructure generated as code, its SAM template validated, a local test run in containers, or a workflow for deploying to production, Claude can draw on one skill built for those four jobs. It is the AWS Serverless Deployment skill, which comes with the AWS Serverless plugin in the Claude plugin marketplace.